**Does `requires_action` block archiving in Claude Managed Agents?**

*"My mental model says a thread with an unanswered tool call is mid-task, so it's busy. That means interrupt first, archive second, correct?"*

The interrupt is unnecessary there. Claude Managed Agents (beta) requires a thread in a multiagent session to be idle before archiving, and `requires_action`, the state of a thread parked on a pending tool call, counts as idle. Suppose a subagent called one of your custom tools and you have decided never to return a result: you can archive that thread directly. Only a thread that is actually running needs a `user.interrupt` beforehand.

Check one thing first. A thread that belongs to a dynamic workflow run cannot be archived while its run is open, even when it is parked on a pending call.